Saskia, a platform engineer at a retailer, delivers Claude's settings from a bootstrap server so that she can change them centrally. She added the proxy address to that server's response, restarted a test laptop's app, and found it still using the proxy from the operating system.

Claude Desktop on 3P does not take its pinned proxy from there. The app reads `egressProxyUrl` (a fixed proxy address) and `egressProxyPacUrl` (a proxy auto-configuration script) from three places only: an MDM profile, registry policy, or a local configuration file. It ignores both keys in a bootstrap server's response.

Saskia needs to put the key on the device through one of those three, for example in the `com.anthropic.claudefordesktop` profile payload on macOS or under `HKLM\SOFTWARE\Policies\Claude` on Windows. The devices need version 1.44121.1 or later, and the app must be quit and reopened.